# Troubleshooting: parsing `BetaMessage` responses from the Claude Messages API (beta)

These entries cover code that reads the `BetaMessage` object returned by `POST /v1/messages`.

**A validator rejects the message `id`.** The `id` is a unique identifier, and both its format and its length may change over time. Remove fixed-length or fixed-pattern checks. To recognize the object, test `type`, which is always `"message"`.

**Reading `container.id` fails on a null value.** The `container` field describes the container used in the request and can be null. It is non-null if a container tool, for example code execution, was used. In that case it holds `id`, `expires_at` (the date-time at which the container expires) and `skills`, the array of Skills loaded in the container. The `skills` value can itself be null.

**A citation lacks the location type the code expects.** A `text` block's `citations` is an array or null, and the citation type follows the cited document. A PDF produces `page_location`, plain text produces `char_location`, and a content document produces `content_block_location`. Separate citation types exist for web search results and for search results.

**Web searches are missing from the tool log.** A logger that filters on `tool_use` skips server tools. Calls to server tools such as `web_search`, `web_fetch` and `advisor` appear as `server_tool_use` blocks, which have `id`, `name`, `input` and an optional `caller`.

**`toolset_name` is absent on a `tool_use` block.** The field is optional, as is `caller`. It names the toolset family when the call targets a toolset member, and its value is 1 to 64 characters matching `^[a-zA-Z0-9_-]+$`. The block's other fields are `type`, `id`, `name` and `input`.